**The MCP Inspector's `Host` header allow-list**

The `Host` header allow-list runs ahead of every route of the MCP Inspector web client's server, including `GET /`. A request is answered `403` unless its `Host` is one of these:

* `localhost` or a `*.localhost` name
* an IPv4 literal or a bracketed IPv6 literal
* the bind host
* the hostname of an `ALLOWED_ORIGINS` entry
* an entry of `MCP_INSPECTOR_ALLOWED_HOSTS`

The port is not part of the comparison.